A developer writing a terminal assistant parses the Claude API's event stream by hand. She wants a small "thinking so far" readout in the status bar and needs to know which event to match and where the number sits.

The estimated token count for thinking, in beta, supplies that number. With the `thinking-token-count-2026-05-13` beta header on a streaming request, an estimate looks like this:

```sse
event: content_block_delta
data: {"type":"content_block_delta","index":0,"delta":{"type":"thinking_delta","thinking":"","estimated_tokens":150}}
```

The event is an ordinary `content_block_delta`. Its `delta` has type `thinking_delta`, and `estimated_tokens` sits inside that `delta` beside `thinking`. Here the text is an empty string while the estimate is 150, so a parser that skips empty text would miss the number. She should read `estimated_tokens` regardless of the text. On models other than Claude Opus 5.6 and Claude Sonnet 5.6, estimates don't arrive with `display: "summarized"`.